If the chart rejects your egress gateway values during a Kubernetes upgrade of self-hosted Claude Managed Agents from 0.17.0 or earlier, look for IPv6 entries. They are refused in `egress.gateway.internalCIDRs` and have to be removed. A connectivity check belongs with this change: your server, DNS, and the Kubernetes API must all be reachable from the egress gateway without relying on the list.